**Intune line-of-business apps and the Claude Desktop MSIX**

An Intune line-of-business (LOB) app built from the Claude Desktop for Windows MSIX installs in user context rather than machine-wide, because the package is per-user. That install fails for standard users without admin rights. Administrators on Team or Enterprise plans who want machine-wide deployment run this command instead:

```powershell
Add-AppxProvisionedPackage -Online -PackagePath "Claude.msix" -SkipLicense -Regions "all"
```

Intune LOB can't run it on their behalf. They either pre-stage the package on target devices before users sign in or deliver the command through a Win32 app or PowerShell script wrapper.